Since an office move, the IP allowlist in front of a print shop's key service contains only the new building's addresses, and the shop's order-quoting assistant has stopped answering. Each Claude API request comes back as a 400 with `cmek_key_network_blocked`.

This error belongs to customer-managed encryption keys (CMEK) on Claude Platform. It says that network access controls, such as a KMS firewall or an IP allowlist, blocked Anthropic's request to the key management service. The key itself might be perfectly healthy, so the network rules are the place to look. The developer allows Anthropic's published IP addresses in the key management service's network rules. If those rules already allow the addresses and the configuration looks correct, the next step is to contact Anthropic support.